A hotel group drafts replies to guest reviews in one large weekly submission. Each of the 9,000 requests starts with the same long brand-voice guide and ends with a short review. To save money, the developer has been cutting paragraphs out of the guide, and the replies sound less like the brand.

Prompt caching offers another route. It caches a prompt prefix, meaning the opening portion that requests have in common, and it can be used with the Message Batches API, which processes Messages requests asynchronously in bulk. When the guide is the prefix shared across requests in the batch, caching it reduces cost and latency.

The developer can restore the full guide, keep it at the start of each prompt, and place the review after it. Budget estimates need some slack: batch requests can be processed concurrently and in any order, so cache hits are provided on a best-effort basis.